Everyone's chats and comments, plus any files that never made it to Claude, disappear permanently when the leftover version of a moved standalone Claude Design project is removed. The option of moving that project to Claude a second time goes away too. The artifact already in Claude stays as it is. This irreversible step, available to the project's owner, is deleting the read-only copy in the standalone version.